A journalism professor has a grading rubric she is proud of and a list of appealing AI activities, but the two don't line up. Her favorite activity gives students no chance to show the skills that the rubric rewards.

The "Assignment Architecture" exercise in Claude Academy's Teaching AI Fluency course starts from the rubric. In this exercise, found in the lesson "Designing assignments for AI Fluency," the educator first references the rubric they already created and the competencies it emphasizes. Next, they discuss with the AI what type of assignment or component would best allow students to demonstrate those competencies, considering a focus on outcome, process, reflection, or a combination. They also explore how the assignment fits within the broader course structure. Following these steps, the professor chooses an activity because it brings out her rubric's competencies and has a place in her course.